Two IDs sit in the environment variables of a greenhouse-automation company's admin script, and the developer isn't sure which goes where in the call that ends a watering-plan job. The job is a Claude Managed Agents session (beta) on a self-hosted worker, represented by a work item inside an environment. In the Python SDK, the work ID comes first as a positional argument and the environment ID is a keyword:

```python
import os

import anthropic

client = anthropic.Anthropic()

work = client.beta.environments.work.stop(
    os.environ["ANTHROPIC_WORK_ID"],
    environment_id=os.environ["ANTHROPIC_ENVIRONMENT_ID"],
)
print(work.state)
```

The last line prints the returned item's state. By default a stop moves the item to `stopping`, and it becomes `stopped` after the worker confirms the shutdown. Run the script away from the worker host with the organization API key, and set `ANTHROPIC_WORK_ID` yourself, because operations tooling doesn't receive it automatically.